To learn how many different people used a skill during a week, adding seven daily figures would count a returning user several times. A Claude Enterprise organization can request the whole range and get an exact count of unique users who explicitly activated the skill, recomputed over the window:

```
GET /v1/organizations/analytics/skills?starting_date=2026-03-01&ending_date=2026-03-08
```

The start date is inclusive and the end date exclusive. The answer is in `distinct_user_count`, returned by the Claude API's beta Get Skill Usage endpoint to keys with the `read:analytics` scope. With a single `date`, the same field covers that one day.